**Cropping a figure out of a PDF with Claude's help**

To cut a diagram from page 12 of a manual, an application needs a bounding box that lines up with the page. The dependable way is to render page 12 to an image locally, send that image to the Claude API and apply the returned pixel coordinates to it, converting them if the image was downscaled. Sending the PDF itself gives no such alignment. The cause is server-side rasterization, which produces page images at sizes outside the developer's control.